# The 0.75 MB default for span content

The default content limit in Claude API OpenTelemetry tracing is 0.75 MB per span, and it applies in Full content mode, where spans (steps in a trace) include prompts and responses. That amount accommodates a 200k-token context window of English text. It also remains under the 1 MB request limit enforced by many observability platforms and proxies. Choosing a partner platform as the **Provider** changes things: the Console then sets a limit that the chosen platform accepts.